**Q: If my Windows app built on the Zoom Meeting SDK shows up before the host does, is there a separate state for that? I'd guess waiting for the host is tracked apart from connecting.**

Yes, it has its own value, `MEETING_STATUS_WAITINGFORHOST`, separate from `MEETING_STATUS_CONNECTING`. These belong to `MeetingStatus`, the type returned by `GetMeetingStatus()` on `IMeetingService`. The Meeting SDK Windows reference in the Zoom plugin of Anthropic's knowledge-work-plugins repository lists eight statuses: `MEETING_STATUS_IDLE` (no meeting), `MEETING_STATUS_CONNECTING` (connecting), `MEETING_STATUS_INMEETING` (in meeting), `MEETING_STATUS_RECONNECTING` (reconnecting), `MEETING_STATUS_FAILED` (failed), `MEETING_STATUS_ENDED` (meeting ended), `MEETING_STATUS_WAITINGFORHOST` (waiting for host) and `MEETING_STATUS_DISCONNECTING` (disconnecting).